**A classifier stop looks like an ordinary response**

The Claude API doesn't signal a safety classifier stop on Claude Opus 5.6 by failing the request. It sends back a normal response, so an application has to read the response's fields to notice what happened. The marker is `stop_reason: "refusal"`. To learn what kind of refusal it was, check whether a category is given: Go and C# code reads `StopDetails.Category`, PHP and Java code reads `stopDetails.category`, and the API's own name for the field is `stop_details.category`.